Waiting, working on something else, or speaking to the user and stopping: those are Claude's possible moves after an application reports that a slow tool has started but not finished. On the Claude Messages API, the first appears as a call to the `wait` tool, the second as calls to other tools, and the third as text with no tool call, which ends the turn. All three are responses to the same input, a `tool_result` block with `status: "running"` from the async tools feature.